**Forward proxy inspects everything, no exemptions. Which MCP tunnel images need its CA?**

For a Claude Enterprise MCP tunnel whose connections are all inspected by a TLS-intercepting forward proxy, `tunnel-client` always needs the proxy's certificate authority (CA). Whether `tunnel-gateway` needs it too depends on how you handle certificates:

| Certificate setup | Images that get the forward proxy's CA |
| --- | --- |
| Setup token | `tunnel-gateway` and `tunnel-client` |
| Your own certificates, no setup token | `tunnel-client` only |

A running install whose CA was created by the setup component counts as the setup token row, even once the token is revoked. Choose full inspection only if you trust the forward proxy with both the setup token and the connect token.